**Design note: rendering nonstandard eval runs with the full hill-climbing viewer**

*Context.* The claude-api skill's `/claude-api hillclimb` workflow improves an app by repeatedly changing it and re-running a fixed eval. Its report builder is fed by what each round normally writes: `summary.json`, `results.jsonl`, `traces/` and `change.*`. A flow that follows this layout needs no preparation before a report is built. Suppose, though, that a team's existing eval harness stores its runs in a directory of a different shape.

*Decision.* Write an adapter for the full viewer, `build-report.mjs`. Adapters are a full-viewer feature and follow the report schema. A typical one is a few dozen lines long and has three jobs:

- build `Turn[]`, the list of conversation turns, out of the run's raw content blocks;
- derive `RepResult.perf`, the performance figures, from `usage`;
- declare the metrics that the run reports.

The adapter is handed directly to `render()`.

*Related full-viewer tools.* For trace formatting, `build-report.mjs <flow> --check` flags the common mistakes in a flow without rendering a report. If the team ends up running several flows at once, `build-report.mjs --index .claude/hillclimb/` generates an `index.html` with a link to every child flow's report. Neither option is part of the lite builder, `build-report-lite.mjs`.

*Boundary.* An adapter addresses input that is shaped differently. A request for more output than the report displays is handled another way: the new view becomes an extra page that sits beside `report.html` and never replaces it. Teams on the lite report would take this route when a user asks for a chart, an on-page diff or a dashboard.